Before another module is begun, a built module that lacks a current check is sent to the verify command, which is displayed as the next step. Two situations lead there. If its notes or test reports were altered after it was checked, the module reads `changed since verified`; if nothing has ever checked it, it reads `not verified yet`. Both labels appear in the live progress pane of Claude Code's code-modernization plugin.